Slow replies are the top complaint about a legal-transcript summarizer, and the product lead asks whether paying for more speed would fix it. The developer is unsure whether users mind the pause before text begins or the pace once it flows.

That distinction matters when evaluating fast mode in the Claude API. Its page, `https://platform.claude.com/docs/en/build-with-claude/fast-mode.md`, explains what fast mode speeds up in terms of output tokens per second versus time to first token, which are the two delays in question. It also gives the pricing and says which tokens that pricing applies to. Before committing, the developer should check the supported models and which of them need a beta header, platform availability and access. The page further covers what fast mode can't be combined with, its rate limits, how it interacts with caching, and the fallback pattern.